**Briefing: two groups of tools in the Vasara plugin for Claude**

*What it is.* Vasara is a legal research plugin for Claude that covers Lithuanian and EU law. Its marketplace listing names 21 tools. Fourteen of them fall into the two groups below, sorted by what their names indicate.

*Legislation and official sources.* Three tools are named for law in general: `search-laws`, `search-legal-acts` and `search-legal-sources`. Three more are named for the bodies that publish material: `search-municipalities-documents`, `search-organization-documents` and `search-organization-websites`. A seventh tool, `get-legal-research-instructions`, is the one in this group whose name begins with "get".

*Projects and insight grids.* Seven tools refer to projects or to what Vasara calls insight grids. `select-project-or-grid` names both. `get-project-documents-list` and `get-project-document-content` concern a project's documents. `list-project-insight-grids`, `get-insight-grid-snapshot`, `calculate-insight-grid` and `query-insight-grid-cells` concern the grids. The listing gives these names and does not define an insight grid.

*Limits.* The listing describes the plugin as read-only, and states that it does not create, edit or submit anything. That statement is made about Vasara as a whole, with no exception noted for the project and grid tools.

*Access.* A Vasara account is required before the plugin can be used. A free account meets the requirement, and so does a paid one.